The QuickDesign skill, in its file `avatar-edit-not-regenerate.md`, covers significant state changes to a UGC (user-generated content) avatar image, for instance an empty mouth when the original photo shows a crystal in it. It tells Claude to still write an edit-style prompt if possible, one that modifies the avatar `@Image1` in place:

```
Edit @Image1: change her mouth to closed and relaxed (no crystal).
```

Escalating to a compose-style prompt, which renders a fresh frame inspired by the references, is allowed only if `nano-banana-2` refuses to honor the edit.